A product manager at a travel agency, Lucía, has a wish list for the agents' Zoom chat: type a short command and get an answer from a language model, tap options on a reply, and receive notices on a schedule. She asks which of Zoom's two chat APIs covers it.

All of it points to the Zoom Chatbot API. The Zoom Plugin's API Selection Guide recommends it for building an interactive chatbot, for rich message formatting (cards, buttons, forms), for handling slash commands such as `/weather`, for responding to button clicks or form submissions, for integrating LLMs such as Claude or GPT, and for scheduled notifications. The guide's AI assistant example shows the command-and-answer pattern she has in mind:

```
User: "/ask What's the weather?"
Bot: "The weather in San Francisco is 72°F and sunny."
```